Order matters when a Go program reads a Claude API response that includes thinking, Claude's internal reasoning: the reasoning blocks come before the answer block, so the answer is not the first entry of `resp.Content`. Looping over every block and branching on its type handles this in the Anthropic Go SDK.

```go
resp, err := client.Messages.New(context.Background(), params)
if err != nil {
    log.Fatal(err)
}
for _, block := range resp.Content {
    switch b := block.AsAny().(type) {
    case anthropic.ThinkingBlock:
        fmt.Println("[thinking]", b.Thinking)
    case anthropic.TextBlock:
        fmt.Println(b.Text)
    }
}
```

Reasoning is read from `b.Thinking` under `case anthropic.ThinkingBlock`, and the reply from `b.Text` under `case anthropic.TextBlock`.